`MCP_INSPECTOR_SECRET_KEY_FILE` is the recommended way to give MCP Inspector v2 its secret-store encryption key when it runs in Docker. The key encrypts the `secrets.json` file in which the Inspector keeps credentials, and this variable supplies it as a file, such as a Docker or Compose secret. The alternative is to pass the key as an environment variable:

```
-e MCP_INSPECTOR_SECRET_KEY=…
```

That form is weaker, since anyone able to run `docker inspect` or `docker exec` can see the value.